Four products are named for SEO work in Anthropic's marketing plugin, found in the GitHub repository anthropics/knowledge-work-plugins. Two of them, Similarweb and Ahrefs, have MCP servers included with the plugin. The remaining two, Moz and Semrush, are given as other options. Plugin files describe workflows by category and use the placeholder `~~SEO` for whichever tool is connected.